Slide decks, spreadsheets, Word documents, and PDFs each have ready-made support in Claude Managed Agents (beta), present in every workspace with no creation step. If an agent will build PowerPoint presentations, for instance, its `skills` array needs only this entry:

```json
{"type": "anthropic", "skill_id": "pptx"}
```

Swapping the identifier for `xlsx`, `docx`, or `pdf` selects Excel, Word, or PDF handling instead. These four short names identify the pre-built Anthropic skills.